An old curl script holds the agent definition for a moving company's estimate tool, and it contains the object `{"type": "auto"}`. The developer rewriting it in HCL is about to carry over a `type` field with the value `auto`.

The Anthropic Terraform provider (beta) uses a different shape from the Claude Managed Agents API here. The type value turns into the key, so the API's `{"type": "auto"}` becomes `{ auto = {} }`. As the default permission policy of the agent toolset, inside an `anthropic_beta_agent` resource, it reads:

```hcl
tools = [{
  agent_toolset_20260401 = {
    default_config = { permission_policy = { auto = {} } }
  }
}]
```

API request bodies shouldn't be copied into HCL, since the shapes can differ; the resource's Terraform Registry page gives the arguments. The policy also affects the moving company's client code: under `auto`, a tool call can pause until the client approves or denies it.